The test suite of the anthropics/claude-code-security-review repository, home of the Claude Code Security Reviewer GitHub Action, is run with pytest to validate functionality. The README gives these commands:

```bash
cd claude-code-security-review
# Run all tests
pytest claudecode -v
```

The first command enters the repository directory. The second runs all tests in `claudecode`, the directory whose `test_*.py` files are the test suites.